During a dry run of his insurance-claims exercise, Marek noticed that every prompt produced an acceptable answer, even a one-line one. Nobody had a reason to improve anything, and the room was finished in minutes.

Marek is adding a breakout, an agent-assembly exercise, to anthropics/agent-sdk-workshop, the workshop repo for the Python Claude Agent SDK. One of the steps for a new breakout is to design an edge case: a scenario where the obvious move is wrong.

The existing customer-support breakout shows the idea with T-1050. A customer reports a duplicate charge and asks for a refund, but the account is past-due, so both charges are legitimate (catch-up plus current). A lazy prompt leads to a bad refund, while a prompt that verifies before acting leads to the correct explanation. Marek builds a claim of that kind into his data, so that careful prompting is what gets the right answer.